The product manager of a small AI writing tool has a recurring frustration: a model scores well on her team's tests and then behaves differently once customers use it. She wonders whether her team is unusually bad at testing.

According to the description of a Code with Claude session on evaluating Replit Agent, the problem is common. It opens with this claim: "Most teams shipping AI products can't build evals that predict how a model will actually perform in production." Evals are tests that measure a model's performance, and production means real use.

In that session, Michele Catasta, President & Head of AI at Replit, shared how his team closed the gap between the two. Their answer included ViBench, a public vibe-coding benchmark that scores whether the generated app works. The recording is linked from the session's page on claude.com.